**Our Claude apps gateway can only reach the outside through a forward proxy. Is there a way to stop it resolving hostnames itself?**

Yes. Claude Code 2.1.277 added an environment variable for this layout:

```
CLAUDE_GATEWAY_PROXY_IS_EGRESS_BOUNDARY=1
```

It is meant for Claude apps gateways whose only egress, meaning their only way out to the network, is a forward proxy. With the variable set to `1`, every outbound request passes the hostname to the proxy, and the name is not resolved locally on the gateway.